The Create Bundle Credential request body, used in the beta Claude API to add a secret to a Claude Tag Bundle, has three required fields and one optional field. It needs `allowed_hosts` (where the credential is sent), `auth` (how it authenticates) and `display_name` (a single-line name of up to 255 characters). The `path_prefixes` field is optional.

```json
{
  "allowed_hosts": ["api.example.com"],
  "auth": {
    "type": "basic",
    "username": "reporting",
    "password": "example-password"
  },
  "display_name": "Reporting service"
}
```